Someone who shares a dashboard in Claude Data may have colleagues without access to the underlying data source, such as a warehouse or CRM. Those colleagues, provided they are in the same organization, can still open the dashboard and see results, because the results come from the sharer's connections. Only the queries that the dashboard needs are covered by this arrangement. The Claude Data feature that does this is called live sharing.